**A 400 error after adding `display` to a Claude Sonnet 5.5 request**

Adding `display` (Ruby: `display_`; C# and Go: `Display`) to the thinking configuration of a Claude Sonnet 5.5 request produces a 400 error when the request runs without up-front thinking. In that mode, `type` is the only field the `thinking` object may contain. Nothing is lost by removing `display`, because summaries of the notes the model writes between tool calls are already present in its `thinking` blocks. The mode with this rule is `between_tools`, and its complete configuration is `thinking: {"type": "between_tools"}`.